**`codeSessionRetentionIncludeSshAndWsl`**

`codeSessionRetentionIncludeSshAndWsl` is an administrator setting for Claude Desktop on third-party (3P). It extends `codeSessionRetentionDays`, the idle period after which the app deletes Code sessions, to sessions on an SSH host or in WSL. Set it to `true` in the same configuration source that supplies `codeSessionRetentionDays`. The key needs Claude Desktop 18.19841.0 or later. Users receive no warning and no notice of these deletions, and the app can't restore a session once it is deleted. To stop deleting SSH and WSL sessions, remove the key or set it to `false`.